The prefix guarantee is one of two promises behind live previews in Claude Managed Agents (beta), the opt-in feature that streams assistant text while the model is still generating. Take the `event_delta` events of one preview, group them by `(event_id, index)`, and join their texts in arrival order. The result matches the beginning of `content[index].text` in the buffered `agent.message`, the complete event sent after the model request finishes. The guarantee covers a prefix only. The joined text can be shorter than the final text, because the server may shed deltas under load.